While reviewing a colleague's pull request, Amara sees a Windows video client that joins a session and then simply waits. She wonders whether some code is missing after the join call.

The Video SDK Windows samples guide in the Zoom plugin for Claude marks the step after joining as CRITICAL: the Windows message loop. All of the Zoom Video SDK Windows samples include one. The version from VSDK_SkeletonDemo is:

```cpp
// 5. Message loop (CRITICAL)
while (running) {
    MSG msg;
    while (PeekMessage(&msg, NULL, 0, 0, PM_REMOVE)) {
        TranslateMessage(&msg);
        DispatchMessage(&msg);
    }
    Sleep(10);
}
```

For as long as the app runs, the inner loop drains pending messages with `PeekMessage` and `PM_REMOVE`, passing each one to `TranslateMessage` and then `DispatchMessage`. Once no messages remain, the outer loop calls `Sleep(10)` and starts again. Amara can ask for this block to follow `sdk->joinSession(ctx)`.